An HR onboarding tool sends welcome emails to new hires in Tokyo, Cairo and São Paulo. The developer has Claude Opus 5.6 translate one casual American template word for word, and a regional manager reports that the Japanese version, though accurate, sounds too familiar for a first contact.

Translation alone often falls short. One of the best practices for multilingual content on Claude Platform is to consider cultural context, since effective communication often requires cultural and regional awareness beyond pure translation.

So the developer stops asking only for converted words and describes the audience in the system prompt:

```text
Rewrite the user's message from English into Japanese for a new employee at an office in Tokyo. Adapt the greeting and tone to local workplace custom.
```

The prompt still names both languages, which improves reliability, and each office gets its own version.